Before letting his team install anything, a studio's tools lead asks for an inventory: what comes in the package, and what outside address does it reach? For the Xsolla AI Toolkit plugin in the Claude marketplace, the listing gives nine components. One is a connector named Xsolla Docs, which connects to `xsolla.mcp.kapa.ai`. The other eight are skills:

- `catalog-design`
- `headless-checkout-integration`
- `login-setup`
- `login-styling`
- `merchant-setup`
- `production`
- `shop-setup`
- `webhooks-impl`

The lead can therefore record one connector and eight skills in his review. Each skill handles one part of running an Xsolla shop, from creating the merchant account to going live, and `shop-setup` serves as the entry point when the goal is a complete shop.